**Who AI Fluency for Scientists is for**

AI Fluency for Scientists (beta), a course on Claude Academy, is aimed at working scientists in the life sciences. Its intended audience covers three kinds of researcher: bench, computational and clinical. The course assumes no prior experience with AI, so a scientist who has never used Claude or another AI tool can begin with the first lesson.